**`task_budget` with just `type` and `total`**

A `task_budget` holding only `type` and `total` is the right form for an agentic loop that resends its complete, uncompacted history on every request. With `remaining` absent, the server tracks the countdown of the advisory token allowance without help from the client. The optional field is for clients that summarize or rewrite history themselves. Task budgets are in beta on the Claude API and need the `task-budgets-2026-03-13` header.

```python
output_config = {
    "effort": "high",
    "task_budget": {"type": "tokens", "total": 64000},
}
```